A code reviewer, Hana, opens a ported file and finds two shortcuts: a small package pulled in at runtime for one helper, and a value left untyped to quiet the compiler. She needs a standard to hold them against.

The ecosystem rules of the run1-toml Translation Rulebook in anthropics/code-migration-kit-with-claude-code, written for the Python-to-TypeScript port of toml 0.10.2, would catch both. The port has zero runtime dependencies, matching the Python original, and uses the Node stdlib only. It targets ES2022 modules with a strict tsconfig committed at the repo root. The type `any` is banned, and translators use `unknown` plus narrowing instead. An exception is possible, but each one needs a `TODO(port):` justification on the same line. `TODO(port):` is the rulebook's greppable marker for a deferred decision.